An administrator who reports only the hours employees saved will miss most of what Claude Cowork contributes, because the biggest impact comes from work nobody was doing previously. Claude Cowork lets users hand multi-step tasks to Claude and receive finished deliverables. That gap between the convenient measure and the real effect is why the value question, "Is it paying off?", is harder to answer than the other two rollout questions, "Are people using it?" and "How deeply?"